`tool_definition` is the type that marks a full tool definition inside a `tool_addition` block of a mid-conversation system message:

```
tool: {"type": "tool_definition", "definition": {...}}
```

This form entered beta on the Claude API on September 22, 2026, behind the `inline-tools-2026-09-15` header. When the request also sends `mcp-client-2026-09-15`, the beta header of the MCP connector, the definition can be an MCP toolset.